**I ran an eval of Claude Fable 5 against Claude Opus 5.6 with identical requests and no effort value. Was that like for like?**

The requests matched, but the effort levels didn't. Effort is the parameter that steers adaptive thinking, and its default on the Claude API depends on the model. Claude Fable 5 and Claude Fable 5.2 default to `high`, while Claude Opus 5.6, Claude Sonnet 5.6 and Claude Haiku 5.5 default to `medium`.

Your eval therefore compared Claude Fable 5 at `high` with Claude Opus 5.6 at `medium`. To compare them at one level, set effort explicitly on both. Before adding other models, check that they list a default effort, because a model without one doesn't support the parameter.